At startup, Claude's system prompt receives only a little metadata from each Agent Skill, and the full `SKILL.md` file is read later, when the Skill becomes relevant. That metadata comes from the YAML frontmatter of `SKILL.md`, which must contain two fields that are each subject to specific validation rules, including length limits and a ban on XML tags. The required pair is `name` (64 characters at most) and `description` (1,024 characters at most).